An HR coordinator is building an onboarding guide with six chapters. Her routine is one request to Claude per chapter, followed by either pasting the result in unchanged or discarding it and writing alone. She wants a steadier way to work.

The Description-Discernment loop from the AI Fluency Framework, taught on Claude Academy, gives her four steps for each task:

1. **Describe** clearly what she needs from Claude.
2. **Discern** the quality of what she receives.
3. **Refine** based on that discernment, with feedback and further iterations.
4. **Integrate** her own expertise and judgment.

She runs all four steps on the first chapter, then starts again at Describe for the second. The loop continues for every task in the project until the guide is complete.